Approximately 150 new organizations, spread across more than fifteen countries, were covered by an expansion that Anthropic announced on June 2, 2026. The announcement followed an early update, dated May 22, 2026, on what Anthropic had learned from the same project. The project being extended to these organizations was Project Glasswing.